Over the stdio transport of the Model Context Protocol (MCP), all messages travel on a single channel, so a client needs a way to tell which subscription a notification belongs to. Specification version 2026-07-28 reuses the JSON-RPC `id` of the `subscriptions/listen` request that opened the stream: send `"id": 1`, and the acknowledgment and each later notification carry `1`. Every notification on a subscription stream includes this value, and stdio clients MUST rely on it for correlation. It sits in `_meta` under the key `io.modelcontextprotocol/subscriptionId`.